**Does Anthropic need to hear from us after we archive a leaked beta MCP tunnel?** *We followed the "This is a beta tunnel" steps for our research preview tunnel in claude.ai: keys revoked, connectors removed, tunnel archived. I figured that was purely internal.*

Yes, notifying Anthropic is part of the procedure. Once the tunnel is archived, contact your Anthropic account team. Think back to what the tunnel's page displayed, too. If it showed no banner, ask the account team for access to MCP tunnels in the same conversation. Setting up a new tunnel requires that access, and since archiving is permanent, the old tunnel won't come back. If the page did carry a banner, the step is simply to contact the team.